Last year Dmitri, a backend developer, tried Amazon Bedrock on his own and left a key in his shell profile. Now his employer routes Claude Code to Bedrock through an LLM gateway, a proxy that issues its own token. He set that token in `ANTHROPIC_AUTH_TOKEN`, yet the gateway keeps rejecting him while teammates with the same instructions get through.

The thing to check is `AWS_BEARER_TOKEN_BEDROCK`, which holds an Amazon Bedrock API key. Whenever it is set, Claude Code puts that key in the `Authorization` header instead of the gateway token. Having `CLAUDE_CODE_SKIP_BEDROCK_AUTH` set, which normally tells Claude Code not to sign requests with AWS credentials, does not change this.

When the gateway issues its own credential, the variable should stay unset. Dmitri removes the line from his profile, clears it in the current shell, and starts `claude` again:

```bash
unset AWS_BEARER_TOKEN_BEDROCK
```